Up to ten seconds of waiting, followed by a retry, was how Claude Code v2.1.246 handled a background service start that collided with an npm install. It applied to npm installations, when the service behind background sessions (Claude Code conversations that run without a terminal attached) failed to start because `npm install -g @anthropic-ai/claude-code` was swapping the binary. Only after that wait and retry did Claude Code report `EACCES: permission denied`.